What Claude does in a Slack channel while a guest is present is decided by the nearest settings level that sets the guest policy, so it helps to know which level supplied the value. Six levels can be named: `default`, `slack_channel`, `slack_default`, `slack_grid_channel`, `slack_parent_channel` and `slack_workspace`. In the Anthropic Terraform provider, these six are the nested attributes of the read-only block `sources.guest_policy`, read from the `anthropic_beta_claude_tag_slack_workspace` data source.

```hcl
data "anthropic_beta_claude_tag_slack_workspace" "example" {
  find_one_by = {
    slack_workspace_id = "T0123ABCD"
  }
  include_inherited = true
}

output "guest_policy_source" {
  value = data.anthropic_beta_claude_tag_slack_workspace.example.sources.guest_policy
}
```